By lunchtime, the developer of a moving company's quote assistant has undone the change that broke the firm's bucket. Her plan is to do nothing more until Anthropic sends an all-clear message.

That message is `external_storage.recovered`, an organization webhook event (beta, Claude API) for customer-owned storage, and it might not arrive. She should confirm the repair herself by getting the bucket with an Admin API key or an `org:admin` token:

```http
GET /v1/organizations/external_storage/{external_storage_id}
anthropic-beta: efs-2026-10-01
```

An immediate request will probably disappoint her: `status.healthy` usually stays `false` until the next check passes, and Anthropic checks once a day. About a day after `status.last_checked_at` is the time to look.

When the field reads `true`, one task remains. She tells her Anthropic account team that the bucket works again, so they can confirm whether Anthropic needs to recover data from the time it failed.